**"Guided summarization" with Claude: what is it, and does it need a special API setting?**

It is done entirely through prompting. The Claude Cookbook guide "Summarization with Claude" (August 2024) uses the term for explicitly laying out a framework in the prompt that Claude has to follow when it writes the summary, such as a list of aspects to cover in a legal document.

By editing the prompt's details you can steer how wordy the summary is, how much technical terminology it uses, and whether it stays at a high level or goes down into specifics. The guide's guided legal example sends the same Messages API parameters as its basic summarizer, using `claude-sonnet-5-5`; what differs is the prompt text.